Analysts at a logistics firm question their shipment data through a Python chat service, and each session piles up large tables. The developer currently makes a second model call to shorten old turns and would like to delete that code.

Compaction, a beta feature of the Claude API, summarizes earlier context server-side when input tokens reach its trigger (default 150K). In the Python SDK, the call goes through `client.beta.messages.create`, names the beta `compact-2026-01-12`, and adds a `compact_20260112` edit under `context_management`:

```python
response = client.beta.messages.create(
    betas=["compact-2026-01-12"],
    model="claude-opus-5-6",
    max_tokens=16000,
    messages=messages,
    context_management={"edits": [{"type": "compact_20260112"}]},
)
messages.append({"role": "assistant", "content": response.content})
```

The beta name uses hyphens, while the edit type uses underscores. The last line is required, because the returned `compaction` block must go back on subsequent requests. Supported models are Fable / Mythos 5/5.1/5.2, Opus 4.6+ and Sonnet 4.6+.